**`key` (Claude beta browser toolset)**

`key` is the action in the Claude beta Messages API's browser toolset that presses a key or a key chord. A "+" combines modifiers with a key, as in "ctrl+a" or "cmd+shift+p". A space sequences presses, as in "Backspace Backspace Delete". Common names like "Return", "Tab", "Escape" and "BackSpace" are supported. The input type is `BetaBrowserKeyInput`.